"Install as app," Anthropic's beta feature for turning Claude artifacts into Mac and Windows apps, has three levels of permissions: Default, App permissions, and Full computer access. Default is the narrowest of them. An installed app at the Default level can only do what it would be able to do in a browser.